**When Claude is talking too much or too little**

If Claude is chiming in too often in one conversation, the user can quiet that thread, and if the problem covers an entire channel, unprompted replies can be switched off for the channel. To get more from Claude Tag instead, tell it which kinds of untagged messages it should answer. Scheduled work is managed elsewhere: anything Claude Tag does on a schedule, not in response to a message, is called a routine and is governed by separate controls.